Omar maintains the infrastructure code for a small game studio and inherited an agent from a former teammate. His question is simple: under whose identity does this thing run? The `anthropic_beta_agent` data source in the Anthropic Terraform provider (public beta), which reads a Claude Managed Agents agent, answers it through the read-only `execution_identity` attribute, the execution principal for runs of the agent.

```hcl
data "anthropic_beta_agent" "build_helper" {
  agent_id = var.agent_id
}

output "principal" {
  value = data.anthropic_beta_agent.build_helper.execution_identity
}
```

The attribute is always present, so Omar will not find it missing. When runs carry no customer-named principal, it is `{"type": "service_account"}`.